A network engineer is about to roll out a gateway rule that limits which agencies' Claude for Government accounts work on her network. Her worry is a typo: would a broken rule quietly let every account through while looking fine?

Claude for Government tenant restrictions are designed so that a malformed header fails visibly. The restriction relies on the `Anthropic-Allowed-Tenant-Ids` header, a comma-separated list of permitted tenant IDs that the proxy injects. When that header is malformed, the request is rejected with HTTP 400 and the error code `tenant_restriction_header_invalid` rather than being allowed.

Malformed covers an empty value, an invalid tenant ID, more than 64 IDs, or more than one copy of the header. One case escapes this check: a request with no such header at all is unrestricted. If she sees `tenant_restriction_header_invalid`, the proxy's header is what needs fixing.